Startup context from CLAUDE.md and MCP servers is added to every turn in Claude Code, so unused material there is paid for repeatedly. Anthropic proposes a cleanup of about ten minutes whose benefit carries into each later session: inspect what those two contribute, then remove what has no place there. The inspection is done with this command:

```
/context
```

Anthropic teaches the procedure in its on-demand webinar "Maximizing Value from Claude Code".